`items.traces.content_mode` is a read-only String in the `anthropic_beta_telemetry_destinations` data source of the Anthropic Terraform provider. It describes what the spans exported to a telemetry destination contain. The attribute has two available values, "metadata_only" and "content". It is one of the trace settings nested under `traces` for each destination in the `items` list, alongside `enabled`, `endpoint_url` and `max_content_bytes`.